The monthly report from a commercial-cleaning scheduling app claimed 41 approval changes across 12 clients. The number came from a counter that increased by one for each webhook received.

Counting deliveries overstates changes. A platform offering Enterprise Frontier Safeguards (EFS) on Claude Platform receives `user_profile.program_status_updated` events when a customer's status might have changed, and events don't map one-to-one to changes. One change can produce several events, each with a different top-level `id`, so discarding repeated IDs doesn't fix the count. An event can also arrive with no visible change in `programs.efs` (`Programs.Efs` in C# and Go).

A more accurate counter reads `data.user_profile_id`, calls `GET /v1/user_profiles/{id}`, compares `programs.efs` with the app's stored copy, and increments only when the two differ.